Pulling an exact quote from a meeting transcript is possible in Claude for users on a Granola Business or Enterprise plan, since transcripts require one of those plans. Finding the right meeting can start from any of four search angles, namely topic, person, company or date, or from browsing Granola folders. These abilities are listed on the Claude Marketplace page for the Granola plugin, which links Claude to Granola's AI meeting notepad.